Three of the 16 tools in a Claude marketplace crypto analytics plugin cost nothing to use and are unable to trade or move funds. All three deal with feedback: `submit_feedback`, `get_feedback` and `get_feedback_preferences`. They belong to the Nansen plugin, whose other 13 tools are read-only data tools that run on Nansen API credits.